**Q: Migrating an MCP server behind a Claude Enterprise MCP tunnel. Which incoming headers can it trust to discover its own public address?**

None of the usual ones. The tunnel's proxy, which forwards requests to your server, removes `Cookie`, `Forwarded`, `X-Forwarded-*`, `X-Real-IP`, and similar request headers, and it adds no forwarding headers of its own. `Host` doesn't help either, because it holds the host and port of the route's internal URL, such as `docs-mcp.example.corp:8080`.

If the server builds its public URL from `Host` or from forwarding headers, set the tunnel hostname explicitly in the server's configuration. With a research preview tunnel, these instructions apply from release 3.0.0 on.